Sixty requests per minute is the shared ceiling for a Claude Enterprise organization's Plugins API calls that create, change, or delete something. The limit is counted per organization. A job that clears installation settings for many Plugins or RBAC Groups draws on this budget along with any other Plugins API writes, because the Claude API's Remove Plugin Installation Setting endpoint (`DELETE /v1/organizations/plugins/{plugin_id}/installation_settings/{target}`) falls under that rate limit.